A developer named Wen added an automatic review step to an agent that writes cited market summaries. Every draft passes on the first try, yet she still finds quotes that drift from the pages they cite. Her instruction to the reviewer reads only "check that citations are accurate."

In Outcomes, the grade-and-revise feature of the Claude Managed Agents beta, a grader agent checks the writer's artifact against a rubric that you write. That rubric has to make the grader produce evidence; without that, the grader approves whatever it is shown. Wen should spell out the verification: fetch every cited URL, search each page for the quoted string, and check that the quote supports the claim attached to it. She should also draw lines that can be checked, such as "the SEC filing itself, not a press release." The grader's findings arrive in the `explanation` of each `span.outcome_evaluation_end` event.